An invited founder booking trains needed to know how the day began and ended, and whether she could get time to ask questions. At Code with Claude London: Extended, on 20 May 2026, check-in and breakfast ran from 08:00 to 09:30. The programme then opened with a community general session on the Founder stage from 09:30 to 09:45, given by Boris Cherny, Anthropic's Head of Claude Code. A closing reception from 15:45 to 18:00 ended the schedule. All times were British Summer Time (BST).

Demos and office hours ran all day under different rules. Attendees could drop by for a demo between sessions, while office hours required signing up in advance.